When a service posts Managed Agents events to `https://api.anthropic.com/v1/sessions/{SESSION_ID}/events` with a general-purpose HTTP library, one extra step ties the Claude API's OpenTelemetry spans to the service's trace. The current span's context has to be copied in alongside `x-api-key`, `anthropic-version`, the `anthropic-beta` header and `content-type` before the request leaves. Session creation requests can carry context the same way. In Python, the line that does the copying calls `TraceContextTextMapPropagator().inject`:

```python
import os
import httpx2
from opentelemetry.trace.propagation.tracecontext import TraceContextTextMapPropagator

headers = {
    "x-api-key": os.environ["ANTHROPIC_API_KEY"],
    "anthropic-version": "2026-10-21",
    "anthropic-beta": "managed-agents-2026-04-01",
    "content-type": "application/json",
}
# Copy the active span's trace context into the request headers.
TraceContextTextMapPropagator().inject(headers)

httpx2.post(
    f"https://api.anthropic.com/v1/sessions/{os.environ['SESSION_ID']}/events",
    headers=headers,
    json={"events": [{"type": "user.message", "content": [{"type": "text", "text": "Summarize the open issues"}]}]},
)
```